Rethrowing a failure as a specific error type without losing the original is shown in Anthropic's standard plugin example with `{ cause: error }`. Before the throw, the catch block around an awaited call records context through `logger.error`: sanitized input, the message and the stack.

```javascript
  } catch (error) {
    logger.error('Data processing failed', {
      data: sanitize(data),
      error: error.message,
      stack: error.stack
    })
    throw new DataProcessingError('Failed to process data', { cause: error })
  }
```

This is the example pattern of the `code-standards` skill in the made-up `code-quality` plugin, from plugin-dev's plugin-structure skill in anthropics/claude-plugins-official.